**Three things I'd like Claude to reach from Slack: our GitHub repos, a public status feed with no auth, and a CRM that uses OAuth sign-in. Which credential types do I create in the Claude Tag Bundle?**

None of the three calls for a Bundle credential. Each has its own route:

- **GitHub:** add the repositories to the Bundle.
- **Status feed:** a service that needs no credential only needs its host allowed.
- **CRM:** for a service that uses another method, such as an OAuth sign-in or a client secret, add a connector to the Bundle in claude.ai.

Save Bundle credentials for services that take an API key, a password or a private key. You add those through the Claude Tag API, which is in beta and available to Claude Enterprise organizations only.